While preparing a quarterly portfolio review, an associate finds that the largest saving on his list is at a company where no executive has volunteered to run the project. The CFO says she will "support" it. He is tempted to mark it ready to start because the number is so big.

The ai-readiness skill in Anthropic's private-equity plugin, found in the financial-services GitHub repository, treats ownership as the real gate for an AI quick win. Its view is that a quick win with no internal owner dies in 90 days. An owner is someone on the management team who will drive the work, not a sponsor who offers support.

The skill labels each company Go or Wait. If no one on the management team wants the project, it tells Claude to mark it Wait regardless of the dollar size.